**New to Claude Managed Agents here. Do I have to write my own shell and file tools before the agent can do anything useful?**

No. Claude Managed Agents includes a prebuilt toolset with bash, file read/write/edit, and search tools. You enable it with one entry in the agent's `tools` list, whose type is `agent_toolset_20260401`. In the Python SDK the call sits under `client.beta`:

```python
agent = client.beta.agents.create(
    name="release-notes-helper",
    description="Looks up a package version and reports on it.",
    model="claude-sonnet-5-5",
    system="You are concise. Use tools when they help.",
    tools=[{"type": "agent_toolset_20260401"}],
    betas=BETAS,
)
```

`BETAS` stands for the beta list your code passes on Managed Agents calls. The API runs the toolset's tools for you, inside the session's environment, which is the container where the agent's tools execute.